An associate's group has just won a mandate from a packaging company that wants to sell itself, and he must add it to the team's list of live transactions. He is unsure which details to collect before he starts.

Deal Setup, the first step of the deal-tracker skill in the investment-banking plugin of Anthropic's anthropics/financial-services repository, tells Claude to capture eight things for each deal. These are the deal name or code name, written as "Project [Name]"; the client, meaning the seller's or buyer's name; the deal type; the role; the deal size; the stage; the team; and the key dates. Size is recorded as expected enterprise value. The team entry names the MD (managing director), VP, Associate and Analyst assigned. For his mandate, the packaging company goes in as the client, because it is the seller.